Organizations that keep their users in Okta, Entra ID or Google Workspace can use those identities with Claude Desktop on 3P and Amazon Bedrock, and so can organizations that use the Identity Center built-in directory. With in-app AWS sign-in, which the four `inferenceBedrockSso*` keys enable, the user's browser is sent on to whichever of these providers the organization set up. The component that performs this redirect is AWS IAM Identity Center.